# First launch with in-app Google sign-in

Claude Desktop on 3P is a deployment in which the desktop app uses Claude models through a third-party provider. When that provider is Google Cloud's Agent Platform (formerly Vertex AI), users with Google Workspace or Cloud Identity accounts can authenticate from inside the app. This option is called in-app Google sign-in.

An administrator enables it with a pair of configuration keys, `inferenceVertexOAuthClientId` and `inferenceVertexOAuthClientSecret`. The two work only together. With both present, the first launch opens on a page titled **Sign in with Google Cloud**. If either key is missing, that page never appears.

The button on the page hands the user over to the system browser, where Google runs its standard consent flow. Meanwhile the app listens on a loopback address for Google's redirect. By default the request covers four scopes:

- `openid`
- `email`
- `profile`
- `https://www.googleapis.com/auth/cloud-platform`

A successful sign-in yields a refresh token, the credential from which access tokens are later obtained. The app encrypts it with the secure storage of the operating system, which is Keychain on macOS and DPAPI on Windows, and then closes the sign-in page.

Sessions never receive the refresh token itself. Each time a session needs to authenticate, it uses a short-lived access token that the app obtained for it by exchanging the refresh token at Google. The app renews that access token in the background.